Has an Access Transparency event been deleted or changed since it was committed to your organization's signed, append-only log? Claude Platform customers with Access Transparency enabled can answer that on their own machines. The transparency log (beta) has an open-source checker from Anthropic, delivered as one Go binary, named `axt-verify`. With a Go toolchain at version 1.27 or later, this command installs it from github.com/anthropics/axt-verify:

```bash
go install github.com/anthropics/axt-verify/cmd/axt-verify@latest
```